Sofia maintains a CI pipeline in which Claude Code works without anyone watching and may use only pre-approved tools. One job is supposed to update a commit hook under `.husky`, and the write is denied on every run.

Her pipeline uses `dontAsk` mode, which denies writes to protected paths, the locations that hold repository state and Claude's own configuration. Claude Code's protected directories include:

- `.git` and `.config/git`
- `.vscode` and `.idea`
- `.husky`
- `.cargo`, `.yarn` and `.mvn`
- `.devcontainer`
- `.claude`, with a few exceptions, such as Claude's own git worktrees under `.claude/worktrees/`

An allow rule in a settings file won't pre-approve the write. Sofia can make the hook change in an interactive session instead, where `default` or `acceptEdits` mode prompts her to approve it.